To plan capacity before exam season, a developer at a flashcard-study service wants consumption numbers from two reporting endpoints. He files an access ticket asking for "two permissions, one per endpoint" and cannot work out what the second is called.

There is no second one. On Claude Models on Google Cloud (Anthropic managed), a single IAM permission, `usageAnalytics.list`, authorizes both usage routes:

```
GET /v1/organizations/usage_report/messages
GET /v1/organizations/analytics/usage
```

The ticket needs only that name. Among the predefined roles, `roles/claude.admin` is the only one that includes it, so his current `roles/claude.user` grant gets HTTP 403 on both routes, and so would `roles/claude.viewer`. If he later adds cost figures from `GET /v1/organizations/analytics/cost`, that route needs a different permission, `costAnalytics.list`, which is also Admin-only among the predefined roles.